**Q: Added an MCP connector. How do I get legal-builder-hub to notice without redoing my profile?**

Run the plugin's cold-start interview with the `--check-integrations` argument:

```
/legal-builder-hub:cold-start-interview --check-integrations
```

In legal-builder-hub, a plugin in Anthropic's anthropics/claude-for-legal repository, this argument re-runs only the integration-availability check from Part 0 of the interview. It updates the `## Available integrations` table in `~/.claude/plugins/config/claude-for-legal/legal-builder-hub/CLAUDE.md` and leaves your role and practice profile untouched. The argument is intended for this situation, and equally for the case where you have removed an MCP connector.